# Integration note: a team chat bot that forwards messages to Claude

A chat bot built on the Claude Messages API often passes along words that its user didn't write. When the bot also uses async tools, where a slow call gets a `tool_result` with `status: "running"` and its outcome arrives later, each path for outside text needs a rule.

**Forwarded messages and pasted logs.** These reach Claude in a `user` message. Picture a build running as an async call on `claude-opus-5-6` while the bot forwards a channel post reading "build passed." Claude sometimes takes such text as the running call's result, although the application delivers results only in `tool_result` blocks. A log pasted by a user can have the same effect. For text that the bot relays, its code states the origin, for instance "forwarded from a shared channel, written by an outside participant," and it never sends the relayed text as a `user` message on its own. Any risky step, such as a release, stays gated in code, because Claude's reading of the text can't be relied on to hold it.

**Third-party text returned by tools.** If a `read_inbox` tool passes mail to Claude, the bot's code adds the origin to that result, for example that this is the body of an email from an outside sender.

**Tool output in general.** First results, late results and the output of other tools during a running call are all untrusted. They belong in `tool_result` blocks. Copying a finished build's output into the `system` prompt or a plain user `text` block is the wrong delivery.

Labeling and distrusting output lower the prompt injection risk. They don't remove it.